# Decision guide: server-managed or endpoint-managed settings for Claude Code

A Claude Enterprise organization can deliver managed settings, the centrally enforced policy for Claude Code, through two channels. Both use the same JSON format and occupy the same highest-priority tier.

## Choose server-managed settings when devices are not managed

No MDM is required. An Owner or Primary Owner writes the settings in the admin console under Organization settings > Claude Code > Managed settings. Each Claude Code client signed in to the organization fetches them at startup and then polls hourly for updates. This channel fits organizations that lack device management infrastructure or have users on unmanaged devices.

## Choose endpoint-managed settings when devices are enrolled

IT pushes the policy straight to machines. One route is native OS policy, meaning macOS managed preferences or the Windows registry, through tools such as Jamf, Intune or Group Policy. The other is a `managed-settings.json` file, which needs OS-level permissions so that end users cannot edit it. On enrolled devices the guarantees are stronger than with server delivery, since the operating system blocks tampering.

| OS | File location |
|---|---|
| macOS | `/Library/Application Support/ClaudeCode/managed-settings.json` |
| Linux | `/etc/claude-code/managed-settings.json` |
| Windows | `C:\Program Files\ClaudeCode\managed-settings.json` |

## If you run both

Do not split one policy across the channels, because they never merge. Claude Code checks server-managed settings first, and if they deliver any keys at all, it ignores endpoint-managed settings entirely. Run `/status` in Claude Code to see which managed source is active.